Claude Models on Google Cloud (Google managed) does not take its fast mode prices from Anthropic's list. Google Cloud sets them, and that covers Claude Opus 5.6 as well. Fast mode is the premium option that yields up to 2.5x higher output tokens per second. Anthropic's own Opus 5.6 fast mode rates, $8 per million input tokens and $40 per million output tokens, apply on a separate offering with a similar name, Claude Models on Google Cloud (Anthropic managed).